Partway into a long coding task, a Claude Managed Agents session may benefit from a course correction without waiting for the turn to end. The session's primary thread can ask a second model for that guidance mid-turn, and an application following the session's event stream receives the advice there as thread events. This behavior requires that the agent be configured for it in its `multiagent` block. The setting that does so is `advisor`, a beta capability that names the advisor model to consult.